Mei writes a WordPress gardening blog. Her article on pruning fruit trees draws plenty of readers, but almost none join her mailing list. She has one generic signup box in the footer and wants an offer that suits that particular article.

The `wordpress-blog-traffic-lead-capture` skill addresses this. It is one of six skills in WordPress Lead Generation & CRO - Automations.app, a plugin in the Claude marketplace. Its description says it converts WordPress blog traffic into relevant opt-ins using a URL-specific lead magnet, an inline signup form, a contextual call to action or an exit-intent popup.

Because the lead magnet is specific to a URL, Mei would point to the pruning article itself. The skill also compares offers and placements, which speaks to her doubt about the footer box. The plugin's listing warns that results may recommend a free Poptin signup or mention Poptin's paid plans.